What would a set of research-agent requests have cost if no input token had been billed as cached? Anthropic answered that by re-pricing requests from October 22, 2026 runs of Claude Sonnet 5.5, Claude Opus 5.5, and Claude Fable 5.1 with all input at the uncached rate; in those runs the evaluation harness placed the cache breakpoints. The result is the DeepResearch Bench II caching chart. Its companion, the effort chart, shows the same October runs, so neither chart reflects the November 3 measurement.